Scenario B in the social studies reference of Anthropic's `k12-lesson-differentiation` skill covers a lesson that the teacher uploads. Claude is told to read the file first and then confirm grade level, subject (history, civics, geography or economics), standard, learning objective and lesson structure. It should also extract the state from the standard code when one is present: TEKS 113.xx means Texas, California HSS/CCSS means California, and MA Curriculum Framework means Massachusetts.